# Worked example: blocking a host that a Claude Tag Bundle allows

An administrator at a Claude Enterprise organization wants an allow entry in a Claude Tag Bundle to refuse all requests to its hosts. The tool is the Python SDK with the Claude Tag API, which is in beta and open only to Claude Enterprise organizations. A domain entry is the Bundle's rule for allowing or blocking matched requests.

**Step 1: confirm that the entry can be edited.** In claude.ai the entry shows a **Read-only** label. That label concerns the entry's allowed methods and says nothing about editing. The value to check is the API's `read_only` field, which is also separate from Claude Tag read-only mode. Here it is `false`.

**Step 2: send the update.** Because `action` changes from allow to block, `match` has to include `ports`, `methods`, and `path_patterns` in the same call:

```python
client = anthropic.Anthropic()

domain = client.beta.organization.claude_tag.bundles.domains.update(
    "apr_01Tk7mWb4XcQ9dF2yLs8Vn3e",
    bundle_id="capp_011CZkZjLP1cWxj5EtMmdgbq",
    match={"ports": None, "methods": None, "path_patterns": None},
    action={"type": "block"},
)

print(domain.action.type)
```

The first argument is the domain entry ID, and the Bundle ID goes in the `bundle_id` keyword. After this call, the entry blocks every request to its hosts, and the script prints `block`.

**Step 3: review the Bundle's other block entries.** One of them has `read_only` set to `true`. It might be an entry that requires approval, since those appear as block entries and refuse requests in the same way. The administrator can't confirm this from the response, because no field marks approval entries among read-only block entries.